**`auto_include_builtin_models: false` in the Claude apps gateway**

`auto_include_builtin_models` is a setting in the Claude apps gateway's `gateway.yaml`. With the value `false`, the gateway exposes only the models that the administrator lists in the `models` block.

```yaml
auto_include_builtin_models: false
```

This affects the `fable` alias. For developers signed in to the gateway, that alias resolves to the ID `claude-fable-5`, so the list needs a `claude-fable-5` entry before they can use it. If Fable 5 is absent from the list, their messages fail with an error beginning `API Error: 400 model claude-fable-5 is not in the operator's model allowlist`.